**One option turns a Go client into a Bedrock client**

Sending a prompt to Claude Opus 4.6 on Amazon Bedrock from Go uses `client.Messages.New` with `anthropic.MessageNewParams`, where `Model` holds the prefixed inference profile ID. Note that the latest SDK defaults to API version `2026-10-21`, and models numbered 4.6 or lower can answer it with a 400 error, so pin an earlier SDK version. What aims the client at Bedrock and picks up the default AWS credential provider chain is `bedrock.WithLoadDefaultConfig(context.Background())`.

```go
import (
	"context"
	"fmt"

	"github.com/anthropics/anthropic-sdk-go"
	"github.com/anthropics/anthropic-sdk-go/bedrock"
)
// ...
	client := anthropic.NewClient(bedrock.WithLoadDefaultConfig(context.Background()))

	message, err := client.Messages.New(context.Background(), anthropic.MessageNewParams{
		Model:     "global.anthropic.claude-opus-4-6-v1",
		MaxTokens: 256,
		Messages: []anthropic.MessageParam{
			anthropic.NewUserMessage(anthropic.NewTextBlock("Why is the sky blue?")),
		},
	})
	if err != nil {
		panic(err)
	}
	fmt.Println(message.Content)
```